**Can an astronomy club's agent keep its observing log?**

Between nights, an astronomy club's agent records which objects members have observed. It runs in a `limited` cloud sandbox on Claude Managed Agents (beta). Hearing that memory changes return 403 there, the volunteer developer starts copying the log into each prompt by hand.

No such workaround is needed. The memory store restrictions apply only to Claude API calls, such as a request that creates or updates a memory. Memory stores mounted under `/mnt/memory/` remain available as files, and the agent can read and write them as each store's access mode allows.

The developer should let the agent edit the log through the mount, after checking that the store's access mode permits writing, and keep any memory-changing API calls outside the sandbox.